**How to bundle or compile a program that embeds Anthropic Sandbox Runtime**

Anthropic Sandbox Runtime (srt), published as `@anthropic-ai/sandbox-runtime`, works as a library as well as a CLI. Three checks apply when you package it into your own program.

**1. Bring the Java agent along.** On macOS and Linux, srt gives JVM tools their proxy settings through an agent jar, which the npm package ships at `vendor/java-proxy-agent/srt-proxy-agent.jar`. If your bundle keeps its own copy, point `javaAgentJarPath` at it. When the jar is not found, srt does not touch `JAVA_TOOL_OPTIONS`, and JVMs behave as they did before the agent. The release workflow builds the jar from `vendor/java-proxy-agent-src/`, and you can build it locally with JDK 17 or later:

```bash
npm run build:java-agent
```

**2. Check the runtime if you set `network.tlsTerminate`.** This option, which terminates TLS inside the SRT process, requires Node or Bun 1.4 or later, since the runtime's `http.Server` must serve a connection delivered with `emit('connection')`. Output from `bun build --compile` runs on whichever Bun built it, so build with 1.4 or later. With an older version, `SandboxManager.initialize` throws up front with a message like "tlsTerminate needs Node, or Bun 1.4 or later (this is Bun 1.3.13)". Programs that leave `tlsTerminate` unset are unaffected on every runtime.

**3. Consider upload sizes before choosing Bun.** With `tlsTerminate` on Bun, an upload to an upstream that has stopped reading accumulates in the SRT process without bound. The proxy does pause a tunnel at 4 MiB of buffered request body (or at the shared 256 MiB), but Bun keeps reading connections that the `SandboxManager` proxy accepted itself. Node holds such a body back, and srt's README recommends it where a sandboxed process may upload more than the host can hold.